**We already run a security-audit integration with a `read:org_audit` key. Can it see Claude Enterprise plugins, and could it change anything?**

It can see them, and it cannot change them. `read:org_audit` is a read-only scope meant for security-audit integrations. On the Plugins API, available to Claude Enterprise organizations only, it grants every `GET` endpoint, archive downloads included, so the integration can list plugins and fetch a version's files. The same scope opens the read endpoints of User management and of the Compliance API.

Two things are excluded. The scope permits no write of any kind, such as uploading a version or deleting a plugin. It also leaves out marketplace validation, the check of marketplace content before you connect it. If you need validation, use a key with `read:plugins` or `write:plugins`, as both grant it.